**Q: So this is odd. I updated Claude Code on my Mac and nearly everything that used to move is now frozen in place. It still works, it just looks static. Is it a bug?**

It's probably your Mac's accessibility preference at work. Claude Code 2.1.353 (December 18, 2026) changed most animations to hold still when the Mac's Reduce Motion setting is on. The change covers most animations, not all of them.

You can bring the animations back from inside Claude Code. Open its configuration:

```
/config
```

Then turn off the option named "Reduce motion". That restores the animations in Claude Code.